`resume`, a command in the openshell-policy quickstart for Claude Managed Agents in Anthropic's claude-quickstarts repository, frees a session's work item by using the session's id. In testing, that id matched the work id. The architecture document calls the match an observation, not a documented contract. The poller already hands the real id to `on-work.sh` as `ANTHROPIC_WORK_ID`, and recording it with each dispatch and refusal would remove the assumption.